Seating 180 wedding guests around feuds, plus-ones and table sizes is the hardest job an event planner app does. Its developer has chosen the highest reasoning setting Apple's framework names and wants to go further for this one request.

The named reasoning levels in Apple's Foundation Models framework stop at high, while Claude also has the effort levels `xhigh` and `max`. Claude for Foundation Models (beta Swift package, OS 27 betas) reaches them in two ways.

For a single request, pass a custom reasoning level naming the Claude effort, `.custom("xhigh")` or `.custom("max")`. It maps directly, which suits the seating chart.

For every request, pin a level on the model:

```swift
ClaudeLanguageModel(name: .opus5_5, auth: auth, fixedEffort: .xhigh)
```

A pinned level takes precedence over per-request hints. Either way, the level must be one the chosen model accepts, as declared by its `ClaudeModel` value.